**`user_profile_id` in operator-paid Python calls**

`user_profile_id` is the Anthropic Python SDK argument that fills the `anthropic-user-profile-id` header. In Linked billing (Claude Platform OAuth, beta), you pass it even when your own organization pays. Both calls below charge you. The first omits `billing_policy`; the second sets it and so needs the beta header. Organizations limited to billing customers get `linked_billing_required` from either.

```python
client = anthropic.Anthropic()

message = client.messages.create(
    model="claude-opus-5-6",
    max_tokens=1024,
    messages=[{"role": "user", "content": "Hello, Claude"}],
    user_profile_id="uprof_01HV9Z",
)

message = client.beta.messages.create(
    model="claude-opus-5-6",
    max_tokens=1024,
    messages=[{"role": "user", "content": "Hello, Claude"}],
    betas=["user-profiles-billing-2026-10-01"],
    user_profile_id="uprof_01HV9Z",
    billing_policy={"type": "billing_policy", "bill_to": "self"},
)
```